Transcript search in Gong, as the discover-brand skill of Tribe AI's Brand Voice plugin for Claude Cowork describes it, has three targets. One is value propositions specific to the company. Another is phrases that recur across successful calls. The third is calls in which competitors are discussed, which the skill seeks out because they reveal positioning.